**Pull request description: gate the stream loop on `stop_reason` and poll before archiving**

This change affects our TypeScript client for Claude Managed Agents, which reads a session's server-sent events (SSE) stream and archives the session when the user asks for that.

*First problem.* The loop exited on any `session.status_idle` event. A session also idles briefly between parallel tool executions and while it waits for a `user.tool_confirmation` or `user.custom_tool_result`, so we abandoned unfinished turns. The loop now handles each event first and then reads `stop_reason.type`:

```ts
for await (const event of stream) {
  handle(event)
  if (event.type === 'session.status_terminated') break
  if (event.type === 'session.status_idle') {
    if (event.stop_reason.type === 'requires_action') continue
    break // end_turn, retries_exhausted, or budget_reached
  }
}
```

*Second problem.* Calling `sessions.archive()` right after the loop sometimes returned a 400 with "cannot delete/archive while running." The stream delivers the idle event a little before the session's queryable status catches up, and `sessions.delete()` hits the same race. We now poll up to 10 times, 200 ms apart:

```ts
let s
for (let i = 0; i < 10; i++) {
  s = await client.beta.sessions.retrieve(session.id)
  if (s.status !== 'running') break
  await new Promise(r => setTimeout(r, 200))
}
if (s?.status !== 'running') {
  await client.beta.sessions.archive(session.id)
}
```

When the status still reads `running` after roughly 2 seconds, the archive is skipped and the session is left to settle or is escalated.

*Known limit.* The poll checks status only. While a workflow run is open, an archive or delete might return a 400 even on an `idle` session, and a successful archive ends the run, so callers must make sure runs have ended first.